Irrelevant material in an agent's context lowers the quality of its answer, and according to Anthropic the context that search pulls in is often irrelevant. The token load is also heavy: a query is sent, results are loaded into context, whole HTML files are fetched from several websites, and the agent reasons across everything before replying. That is how Anthropic's February 2026 announcement of dynamic filtering described the workflow of agents that rely on basic web search tools.